**`CLAUDE_CODE_DISABLE_UNCHECKED_ACTIONS_ERROR`**

`CLAUDE_CODE_DISABLE_UNCHECKED_ACTIONS_ERROR` is the opt-out for a change made in Claude Code 2.1.337 on December 4, 2026. That release made `claude -p` runs and SDK runs finish with `is_error: true` and exit code 1 whenever auto mode had been unable to check an action. Setting the variable to `1` opts a run out of that behavior:

```bash
CLAUDE_CODE_DISABLE_UNCHECKED_ACTIONS_ERROR=1 claude -p "run the tests"
```